An engineer at a logistics company has an agent that audits shipment records through an MCP server, with permission policies on its tools. She worries that helpers spawned for a large batch will lack access or will bypass those policies. In Claude Managed Agents (beta), a dynamic workflow is a plan that the session's agent writes for a many-piece job, and it can define its own agents. Such an agent takes its system prompt from the workflow and runs on the session agent's model. It receives the session agent's `tools`, `mcp_servers` and skills. Today it gets all of them, although the API doesn't promise that. Its tools keep their permission policies, so the controls she configured still apply. A helper needing a different model or tool set belongs in `workflows.predefined_agents`, where it runs with its own configuration.